**Q: I forked Anthropic's Long-Horizon Coding Agent demo and have the infrastructure up. How do I get the agent's container image into AWS?**

A: The deployment checklist for new forks in LEARNINGS.md of anthropics/riv2025-long-horizon-coding-agent-demo does it in three steps: log Docker in to Amazon ECR, build the image, and push it.

```bash
aws ecr get-login-password --region <REGION> | docker login ...
docker build --platform linux/arm64 -t <ECR_URI>:latest .
docker push <ECR_URI>:latest
```

Here `<REGION>` is your target AWS region, such as `us-east-1`, and `<ECR_URI>` is your ECR repository URI, which `make show-config` gives you. The checklist abbreviates the arguments to `docker login`. The repository was built for the AWS re:Invent 2025 demo and is archived, so it is no longer maintained and is provided as-is for reference.